**Q: A teammate left notes on how she connected Claude to Company A's remote MCP server. Can I reuse them as-is for Company B's?**

Get Company B's own instructions instead. Connection instructions for a remote MCP server (a service offering remote access to tools over the MCP protocol) are specific to that server, and the company providing it is the one that supplies them. Your teammate's notes reflect what Company A published for its server.

What carries over is the general outline for the Claude API's MCP connector: review the server's documentation, make sure you hold the needed authentication credentials, then follow the provider's instructions. Company B's server also needs its own review of security practices and terms, and you should connect only if you trust it.